For each reply his agent produces, Kwame wants to record which model wrote it, which session it belongs to and whether it hit an error. He has been tracking these details in his own variables.

The Python Agent SDK puts them on `AssistantMessage`, the dataclass for an assistant response:

```python
@dataclass
class AssistantMessage:
    content: list[ContentBlock]
    model: str
    parent_tool_use_id: str | None = None
    error: AssistantMessageError | None = None
    usage: dict[str, Any] | None = None
    message_id: str | None = None
    stop_reason: str | None = None
    session_id: str | None = None
    uuid: str | None = None
```

Two fields are required: `content`, the list of content blocks, and `model`, the model that generated the response. The other seven default to `None`. Kwame reads `model`, `session_id` and `error` directly. `usage` holds per-step token usage with the same keys as `ResultMessage.usage`; he should read the SDK's guidance on tracking per-step usage before using those counts. `stop_reason` is usually `None` here and is read from `ResultMessage`.